Support agents at a furniture retailer keep one conversation with their AI helper open for a whole shift. When the platform team ships a new refund lookup at noon, nobody's helper can use it until the next morning. Mei, who owns the helper, wants new functions to reach chats already under way.

The helper gets its tools from a Model Context Protocol (MCP) server. If the application refreshes its tool registry when a tool-change notification arrives, ongoing conversations get the most current set of tools, and the LLM adapts dynamically to new functionality as it becomes available. Mei's client subscribes through `subscriptions/listen` with `"toolsListChanged": true` (protocol version 2026-07-28), reacts to `notifications/tools/list_changed` by calling `tools/list`, and updates what the model can call. The server must declare `"listChanged": true` in its tools capability. Notifications are best effort, so polling remains as a backstop.